"Do we need a script for this, or can I just click something?" asks an engineer at a bike-sharing company. A colleague wants Claude to reach one more GitHub repository from Slack, and nothing similar is planned.

For that single request, clicking is right. A Claude Tag Bundle gives Claude repository access wherever it is attached in Slack, and a one-time change is best made by editing the Bundle in claude.ai.

Managing a Bundle's repositories through the Claude Tag API suits three other cases:

- The company keeps the list of repositories that Claude can use from Slack under version control.
- A pipeline grants or removes a team's repositories.
- Claude should read a repository without writing to it.

If the company later automates team setup, the API becomes the fit. It is in beta (header `experimental-claude-tag-2026-10-21`) and limited to Claude Enterprise organizations.